# Six mistaken assumptions about Managed Agents memory stores

Developers new to memory stores, the beta feature that gives Claude Managed Agents persistent memory across sessions, can easily assume behavior that the platform doesn't have.

**"The 10,000-memory limit is shared by all my stores."** Each store has its own limit of 10,000. Separate stores for each user, for shared domain knowledge and for project context are less likely to fill than one general-purpose store.

**"Dreaming cleans a store in place."** A dreaming session consolidates fragmented content into a separate, new output store and leaves the original unmodified. Switch sessions to the output store, then archive or delete the original.

**"Starting a new store cuts the agent off from the old one."** A session can attach both. Give the outgrown store `read_only` access and attach a fresh store for new content, and the agent reads from both while writing only to the new one.

**"Archiving is a pause."** `client.beta.memory_stores.archive(store.id)` (Python) is one-way, with no unarchive. The store becomes read-only and can't be attached to new sessions. Deletion goes further: `DELETE /v1/memory_stores/{memory_store_id}` permanently removes the store, its memories and its versions.

**"Any version can be redacted right away."** A version is the immutable snapshot written by each change to a memory, and the current head of a live memory can't be redacted. Write a new version or delete the memory first, then call `client.beta.memory_stores.memory_versions.redact(version_id, memory_store_id=store.id)` on the old version. Redaction is meant for leaked secrets, PII and user deletion requests.

**"Redaction erases the evidence of the change."** Only the content of that historical version is scrubbed. The record of who did what and when survives, which is what makes redaction suitable for compliance workflows.